**`askWhenAutoModeCannotCheck` option**

`askWhenAutoModeCannotCheck` is a boolean TypeScript Agent SDK option (default `false`) that requires v0.3.339 or later. Set to `true`, it delivers tool calls to your `canUseTool` permission callback instead of denying them when auto mode's safety check isn't available. Enable it only when a person answers the callback, because a call that is allowed there runs unchecked. Claude Code still denies some calls itself, for example when the check times out, and it denies all of them if the session loads any custom auto mode block rule.

```typescript
options: { askWhenAutoModeCannotCheck: true }
```